**Promoting a colleague's design system to the default**

Suppose an Owner on a Claude Team or Enterprise plan wants a teammate's design system preselected for new artifacts. The steps run in a fixed order. First, the creator opens the Share dialog and invites the Owner or Primary Owner at the highest access level. Next, that Owner shares the design system with everyone in the organization. Only then can it be set as the organization default in Claude Artifacts.